After a member makes a test tool call through a Claude Enterprise MCP tunnel, you need the last 2 minutes of the proxy's log. Docker Compose limits the window with `--since 2m`:

```bash
docker compose logs --since 2m mcp-proxy | grep "request completed"
```

Helm writes the limit as `--since=2m` and selects the proxy container with `-c mcp-proxy`:

```bash
kubectl -n mcp-tunnel logs -l app.kubernetes.io/component=gateway \
  -c mcp-proxy --prefix --tail=-1 --since=2m | grep "request completed"
```

Both commands keep only the lines containing `request completed`.